**Q: Half my sales week goes to digging through Salesforce, my inbox and my calendar just to get ready for calls and write reports. Can Claude actually help, or will it hand me a summary I can't verify?**

It can help, and you can check its work. Claude can connect to your calendar, your email and your CRM, which is where the information for preparation, follow-up and reporting is usually scattered. With those connections in place, Claude prepares that work for you. It can also name the email thread or CRM record that each point came from, so you can trace a claim in a call brief back to where it originated. The same facts can then become decks and documents that you finish with your team.